**The `email` scope and first-time sign-ins**

The `email` scope lets an app using Sign in with Claude (beta) check for an existing account when an ID token arrives with an unfamiliar `sub`, the per-app user identifier. The app looks for an account with the same email address so that the user doesn't end up with a second one. If no account has the address, the app presents its privacy policy and its own terms, and only then creates the account. It stores the `sub` on that account and starts its own session.